A status page that a developer built for a chain of climbing gyms shows "fully erased" the moment a Slack channel's cleanup call succeeds, and it flags every later error code as a bug. Both rules need adjusting.

With the Claude Tag API, a beta for Claude Enterprise organizations only, a channel removal plays out in two stages. The channel's settings and Bundle attachments are gone at once. The rest of the data being removed, such as sessions and memory, is deleted in the background, so "removed" is a more accurate label than "fully erased."

The status codes mean different things as well. A `404` on a request that uses the removed channel's ID is expected from then on. A `400` returned by the removal request itself is the signal to check the channel removal rules.